Members of a farm co-op order produce through a site whose coding agent consults a stronger model once, at the start, and never again. Later troubles go unreviewed.

The suggested timing block for the advisor tool (beta, header `advisor-tool-2026-03-01`) gives the executor, the model doing the work, three further reasons to call its advisor model:

- It is stuck: errors recur, the approach isn't converging, or results don't fit.
- It is considering a change of approach.
- It believes the task is complete.

The last trigger has a precondition. Before that call, the executor makes its deliverable durable by writing the file, saving the result or committing the change. An advisor call takes time, and if the session ends while it runs, a saved checkout fix persists while an unwritten one is lost. The block is prepended to the executor's system prompt.